**The S&P Global Plugin for Claude: An Overview**

The S&P Global plugin is listed in the Claude Marketplace as a set of financial data and analytics skills. Those skills cover three kinds of work: company tear sheets, industry transaction summaries and earnings call previews. The listing adds that more skills are coming soon. It describes the plugin as built for financial professionals who need institutional-grade research and analysis, "grounded in the data that moves markets."

Four components make up the plugin. One is a connector named Spglobal, which connects to kfinance.kensho.com. The other three are skills, each aimed at producing a particular kind of document: earnings-preview-single, funding-digest and tear-sheet.

The earnings-preview-single skill works on one company at a time. It generates a concise equity research earnings preview of 4-5 pages, and to build it the skill analyzes the company's most recent earnings transcript, its competitor landscape, its valuation and recent news.

The funding-digest skill takes a wider view. Instead of one company, it looks across the sectors or companies that a user watches, and it produces a one-page PowerPoint slide. That slide summarizes the key takeaways from recent funding rounds and from notable capital markets activity among those watched sectors or companies.

The third skill, tear-sheet, handles the company tear sheets named in the plugin's description. A tear sheet is a professional summary document about a single company, the kind of thing a user might also ask for as a company one-pager or company profile.